The file content_rewrite.md is a reference inside the seo-ai-visibility skill, which belongs to Anthropic's small-business plugin in the anthropics/knowledge-work-plugins GitHub repository. Titled "Content Rewrite," it explains how to write web pages that read well to a customer and that quote accurately when a machine reads them. The guide takes the position that these two goals "are the same thing more often than the SEO industry admits," where SEO means search engine optimization.